**Q: New to MCP Apps. What does the actual TypeScript call look like for saving a CSV from my app's UI in Claude?**

Create an `App`, connect it, and call `app.downloadFile` with the file in `contents`:

```ts
import { App } from "@modelcontextprotocol/ext-apps";

const app = new App({ name: "Shopping list", version: "1.0.0" });
await app.connect();

// inside a click handler:
const { isError } = await app.downloadFile(
  {
    contents: [
      {
        type: "resource",
        resource: {
          uri: "file:///shopping-list.csv",
          mimeType: "text/csv",
          text: "item,quantity\nmilk,2\n"
        }
      }
    ]
  },
  { timeout: 600_000 }
);
```

The `uri` supplies the saved name, `shopping-list.csv`, and `text` holds the data. The second argument sets `timeout` in milliseconds, so the SDK waits longer than its 60-second default. You need `@modelcontextprotocol/ext-apps` 1.1.2 or later, and you should confirm that `app.getHostCapabilities()?.downloadFile` is set before calling.